# Decision Guide: Live Class or Event Companion in a Zoom Video SDK Flutter App

The Flutter guide inside the Video SDK skill of the Zoom plugin, a partner-built Claude plugin in Anthropic's `knowledge-work-plugins` repository (`partner-built/zoom-plugin`), outlines four high-level scenarios for Flutter apps built on the Zoom Video SDK. They are a custom mobile collaboration room, a telehealth or support session app, a live class or cohort experience, and an event companion app. The questions below help separate the last two.

**Does an instructor host the session?**
If so, the live class or cohort experience is the closer match. In that scenario the instructor hosts, and the session includes participant management.

**Is transcription or cloud recording wanted?**
The guide lists transcription and cloud recording control under the live class scenario, and it marks them as optional. A class app can include them or leave them out and still fit the pattern.

**Is the app a light companion to a live event?**
That describes the event companion app, which the guide calls a lightweight mobile client for live events.

**Should the interface respond to session conditions?**
The event companion scenario draws on live stream/session status and on quality telemetry, and it uses those signals for UX adaptation, meaning that the user experience adjusts to what they report.

**Neither fits?**
An app for team collaboration, or one for telehealth or support appointments, matches one of the guide's other two scenarios instead.